Board game cafés use a rules-answering app so that staff can settle disputes at the table. Rulebooks reach its Go backend in three ways: an uploaded PDF, a link to a publisher's PDF, or house rules typed into a text box. The developer has sketched three separate code paths for handing them to Claude.

One helper covers all three. The Anthropic Go SDK's `anthropic.NewDocumentBlock` is generic and accepts any source type, so only the source struct differs:

```go
// uploaded PDF, base64-encoded
anthropic.NewDocumentBlock(anthropic.Base64PDFSourceParam{Data: b64})

// PDF at a URL
anthropic.NewDocumentBlock(anthropic.URLPDFSourceParam{URL: "https://..."})

// plain text
anthropic.NewDocumentBlock(anthropic.PlainTextSourceParam{Data: houseRules})
```

Each call returns a document block, the part of a Claude API message that carries a document, and the app passes it to `anthropic.NewUserMessage`. `MediaType` and `Type` are set automatically.